**My API spec models payment IDs with `oneOf`. Can that go straight into Claude structured outputs?**
*There's also a `not` clause further down.*

Neither keyword survives: structured outputs, which constrain Claude's response to a JSON Schema, answer both `oneOf` and `not` with a 400 error. Rewrite the alternatives as `anyOf` and remove the `not`.

Watch what sits beside the `anyOf`. Keywords such as `type` or `properties` in the same schema object also cause a 400, so move them into the branches. Annotations like `title` and `description` can stay:

```json
{
  "title": "Payment ID",
  "anyOf": [
    { "type": "string", "format": "uuid" },
    { "type": "integer" }
  ]
}
```

Some rules and limits aren't the same on Claude 5.5 and earlier models.